A developer who moves Claude Fable 5.2 (`claude-fable-5-2`) requests from individual Claude API calls into batch processing has to remove the server-side refusal fallback setting first. Individual calls may carry a field like `fallbacks: [{ model: "claude-opus-4-8" }]`, a beta option that lets another model take over after a policy decline. The same field is not accepted in a batch, because the Batches API rejects `fallbacks`.